# How to hold and answer a wait call with Claude API async tools

On a model that supports async tools, Claude calls the wait tool (type `wait_20261101`) to wait for a tool call that is still running. The response has a `stop_reason` of `tool_use` and includes:

```json
{ "type": "tool_use", "id": "toolu_02", "name": "wait", "input": { "timeout_seconds": 120 } }
```

Claude may set `timeout_seconds` to limit this one wait, or omit it. The API doesn't act on the value. Holding the call means leaving it unanswered for a while.

1. **Check for running calls.** If there are none, answer at once, because no result can arrive.
2. **Check for other calls in the response.** If there is one, answer at once. A single message answers every call of a response, so holding would delay the other tool's first result. A server tool call or an MCP connector call with no result counts too.
3. **Compute the limit.** Take the smaller of `timeout_seconds` and the `max_wait_seconds` value from the wait tool's declaration. With 120 and 600, the limit is 120 seconds. When neither is set there is no limit, so consider one of your own.
4. **Hold.** Stop when a running call has a result to send, the user sends a message, or the limit passes, whichever comes first.
5. **Answer.** Anthropic recommends the wording below, which the API doesn't check. A late result is a later `tool_result` for an async call.

| The answering message | `content` |
| --- | --- |
| Has a late result, running or final | `A result arrived.` |
| Has none, a call is left running | `No news. The wait ended after {seconds} seconds.` |
| Has none, no call is left running | `No call is running.` |

Fill `{seconds}` with the whole seconds held, or `0` if you didn't hold. The limit covers one wait, and Claude can call `wait` again. To give up on a call that never finishes, end that call.